Independent farmers sell honey, cheese, and preserves through a regional food marketplace, and its developer wonders whether a back-office assistant makes sense when the users are outside vendors instead of employees.

It does. The merchant agent in Claude for commerce, an open-source reference blueprint to fork and adapt, is built for whoever runs the store. That can be a business's own operations staff or the sellers on its platform, so the beekeeper and the marketplace's in-house team are both intended users.

Integration happens through the merchant agent's own backend interface, distinct from the one that the blueprint's customer-facing shopping agent uses. Through it the agent reaches five kinds of system: analytics, catalog, inventory, pricing, and campaigns. The developer's job is to implement that interface over the marketplace's services.